An object schema that omits `additionalProperties: false` is one example of a definition outside the JSON Schema limitations, since every object must set it. On Claude Opus 5.6, a custom tool qualifies for strict tool use only when its `input_schema` (Java and PHP `inputSchema`, C# and Go `InputSchema`) stays within those limitations. Developers should also strip nonstandard keywords and write handling for output that doesn't match the schema. Tools meeting the condition get the flag `strict: true`.